**Plan review: a draft rollout of Enterprise Frontier Safeguards**

A team on Claude Models on Google Cloud (Anthropic managed) drafted a plan for Enterprise Frontier Safeguards (EFS, beta). Reviewer comments follow each line.

*"Budget: nothing, since EFS is free."* Anthropic doesn't charge for it, but the cloud provider does bill storage, reads, writes, key operations and applicable network transfer. Anthropic accesses the bucket from its own regions, which can change the transfer figure.

*"Staffing: one Organization Admin."* That person connects the bucket, turns on EFS per workspace and attaches any key in the Claude Console. Add a cloud admin to run the Console's setup file, which creates the Google Cloud Storage bucket and a key and gives Anthropic access. Name reviewers for Safety Cases too.

*"Accepting the terms touches only our organization."* Acceptance also turns on the Compliance API, which records activity, for other eligible organizations linked to our Verification Portal profile. Those linked afterward can get it too. It also lets an Organization Admin turn off Anthropic Human Review.

*"Try a customer-managed key, and roll back if needed."* Attaching one turns on Access Transparency, the record of Anthropic personnel access to covered data, for that workspace, and it can't be turned off. Turning on EFS or turning off Anthropic Human Review does the same here. On Claude Platform on AWS, only EFS and a customer-managed key trigger it.

*"Extend EFS to customers next quarter."* EFS is for internal use unless Anthropic approves the company to offer it. With approval, different Access Transparency rules apply only in the organization carrying customer traffic.